The Graphify plugin for Claude has two behaviors that can have lasting effects. First, selecting a workspace can change the user's account default. Second, when trail capture is enabled, some queries can also save their query intent as repository memory, which is Graphify's feature for recalling saved decisions and constraints and saving notes for future work.